# Check each link or switch links off? A choice for self-hosted Claude Managed Agents

When a self-hosted Claude Managed Agents server calls the Claude API with no model gateway, an image or document in a user message can arrive as a `url` source, and the Claude API loads it. That load can reach any site. It falls outside the server's web and MCP settings and works even with web tools off. Since a URL can carry data to the site that it names, a message from an untrusted source can leak data this way. Three controls are available.

**Check URLs in your application.** Inspect the URLs in untrusted messages before you send those messages to a session. This control lives in your code and affects only your application.

**Send the content itself.** For files that your application already holds, use a `base64` source for images and documents, or a `text` source for documents. These types also suit a server with a model gateway or a provider other than the Claude API, where a `url` source gives the model nothing but the URL.

**Turn off images and PDFs by URL.** An organization admin changes this setting in the Claude Console, not on your server. The right organization is the one that your server's Developer API key belongs to.

The third control has the widest reach: it applies to every application in that organization. If another team's application uses the same organization and sends PDFs by URL, that application is affected too, so talk to its owners before the admin makes the change. If your server is the organization's only application, the setting touches nobody else.